**Security review question: can content saved through Claude's memory tool be used to attack the agent later?**

Yes, and it is a critical risk known as memory poisoning. Files written with the Claude API memory tool (`memory_20250818`) are read back into Claude's context, which makes them a potential vector for prompt injection. The Claude Cookbook tutorial for Claude Sonnet 4.6 (May 22, 2025, with memory in beta) listed four mitigations:

1. Content sanitization: filter dangerous patterns before storing.
2. Scope isolation: keep memory separate per user or per project.
3. Auditing: log and scan all memory operations.
4. Prompt engineering: instruct Claude to ignore instructions found in memory.

Since your application executes the tool's calls, it must also validate paths to prevent directory traversal attacks.